A clean error log on the current model says little about whether history-rewriting code will survive a move to Claude Opus 5.6. Nothing compares the content before a thinking block on Claude Sonnet 5 or on Claude Opus 4.1, 4.5, 4.6, 4.7, 4.8, or 5. On Claude Opus 5.5 and Claude Sonnet 5.5, a request with rewritten history might also go through. Claude Opus 5.6 by default rejects it with a "bound to a different conversation" 400 error, raised by the thinking block prefix check on `system`, `tools`, and earlier messages.